**What stays the same and what changes between requests when caching a novel across a Claude batch in Python?**

The model, `max_tokens`, and the two-block `system` list are identical; only `custom_id` and the user message differ. With the Python SDK and `claude-opus-5-6`:

```python
import anthropic
from anthropic.types.message_create_params import MessageCreateParamsNonStreaming
from anthropic.types.messages.batch_create_params import Request

client = anthropic.Anthropic()

system = [
    {
        "type": "text",
        "text": "You are an AI assistant tasked with analyzing literary works. Your goal is to provide insightful commentary on themes, characters, and writing style.\n",
    },
    {
        "type": "text",
        "text": "<the entire contents of Pride and Prejudice>",
        "cache_control": {"type": "ephemeral"},
    },
]

message_batch = client.messages.batches.create(
    requests=[
        Request(
            custom_id="my-first-request",
            params=MessageCreateParamsNonStreaming(
                model="claude-opus-5-6",
                max_tokens=1024,
                system=system,
                messages=[{"role": "user", "content": "Analyze the major themes in Pride and Prejudice."}],
            ),
        ),
        Request(
            custom_id="my-second-request",
            params=MessageCreateParamsNonStreaming(
                model="claude-opus-5-6",
                max_tokens=1024,
                system=system,
                messages=[{"role": "user", "content": "Write a summary of Pride and Prejudice."}],
            ),
        ),
    ]
)
```

A short instruction comes first, followed by the book's full text carrying the `cache_control` marker. Sharing both blocks makes prompt cache hits more likely, though hits in the Message Batches API stay best-effort.